Two kinds of trouble hit a city newspaper's archive tool, where an agent indexes decades of articles in bulk: a job breaks partway, or a job never begins. The developer's alerting catches only the first kind, because it looks solely at how jobs finish.

One event covers both in Claude Managed Agents (beta). For dynamic workflow runs, the multi-thread jobs an agent starts for work with many pieces, `workflow_run.error` reports either a run's error or a start that the server refused. Its payload has `workflow_run_id` and `error`, which holds a `type` and a `message`, the same fields as `result.error` on `workflow_run.status_ended`. A single formatting function can therefore serve both events.

The alert can branch on the id. A value identifies the run that had the error, while `null` means no run was created, leaving no run record to update.